**Design note: read access to an Enterprise Frontier Safeguards bucket**

This note covers who can see what in customer-owned storage for Enterprise Frontier Safeguards (EFS, beta), where data is kept in a bucket in our own cloud account.

**Transcripts drive the access plan.** Anthropic writes Transcripts, the copies of our prompts and responses, in a form our team can read. They might include requests that never result in a Safety Case, so we can't assume the bucket holds only case-related text. We should decide deliberately who gets read access.

**Splitting destinations isn't an option.** Transcripts and Safety Cases are delivered to the same bucket, and EFS doesn't let us take one and decline the other. Receiving Safety Cases in our bucket means receiving Transcripts there as well.

**Anthropic's access inside the bucket is limited.** It can read Safety Cases and the Safety Case Responses we write. On Amazon S3 it does so through the review role. Its identities can't read our Transcripts, and they can't write or change our Safety Case Responses.

**A record exists outside the bucket.** Safety Cases, Safety Notices, and Safety Case Responses are together called Safety Correspondence. Wherever Safety Cases are delivered, Anthropic keeps its own record of that correspondence, readable by authorized Anthropic personnel. The record holds no prompts or responses.

**Sealed Safety Data stays closed to us.** This category holds prompts, responses, and model reasoning encrypted in Anthropic's format for automated safety monitoring. Our team can't read it despite owning the storage, so it can't stand in for Transcripts in any review process.